**Q: Can the Claude apps gateway use Amazon Bedrock in AWS GovCloud (US)? I assume I only swap the region.**

It can, but the region is one of three changes:

1. **Region:** set the upstream's `region` to `us-gov-west-1` or `us-gov-east-1`.
2. **Model IDs:** use `us-gov.` inference profiles in place of the `us.` profiles in the gateway's built-in catalog. Run `aws bedrock list-inference-profiles --region <region>` to see which ones your account has.
3. **IAM permissions:** write `arn:aws-us-gov:` for `arn:aws:` and `us-gov.anthropic.*` for `us.anthropic.*`.

One warning applies if the gateway also has upstreams outside GovCloud: a developer's whole conversation can go to one of them without notice. Prevent that by giving every upstream a `groups` list and keeping each developer's groups all inside or all outside GovCloud (v2.1.314 or later on the gateway server).